At a public aquarium, an AI agent will chart water-quality readings from the tanks. It has to install plotting libraries, and it has to reach an MCP server through which the staff expose their sensor data. The Java developer wants those two things allowed while the network otherwise stays limited.

`BetaLimitedNetworkParams` in the Anthropic Java SDK fits. It configures limited networking for a Claude Managed Agents cloud environment, a beta feature, and its builder offers two relevant switches. `.allowPackageManagers(true)` permits package managers, and `.allowMcpServers(true)` permits MCP servers.

```java
var config = BetaCloudConfigParams.builder()
    .networking(BetaLimitedNetworkParams.builder()
        .allowPackageManagers(true)
        .allowMcpServers(true)
        .build())
    .build();
```

Both classes come from `com.anthropic.models.beta.environments`. The aquarium's setup code passes `config` to `.config(...)` on `EnvironmentCreateParams.builder()` when it creates the environment.